**List Message Batches on Claude Platform on AWS**

List Message Batches (`GET /v1/messages/batches`, beta API reference) is called on Claude Platform on AWS through the host `aws-external-anthropic.$AWS_REGION.api.aws`. The curl request is signed with SigV4 via `--aws-sigv4`, passes the AWS access key pair in `--user`, and adds headers for the session token and the workspace ID.

```bash
curl https://aws-external-anthropic.$AWS_REGION.api.aws/v1/messages/batches \
    -H 'anthropic-version: 2026-10-21' \
    --aws-sigv4 "aws:amz:$AWS_REGION:aws-external-anthropic" \
    --user "$AWS_ACCESS_KEY_ID:$AWS_SECRET_ACCESS_KEY" \
    -H "x-amz-security-token: $AWS_SESSION_TOKEN" \
    -H "anthropic-workspace-id: $ANTHROPIC_AWS_WORKSPACE_ID"
```